A mobile game studio hosts its backend in a Google Cloud project and wants Claude to write quest dialogue. It has chosen the offering that Google manages, and the Go developer needs to know which package connects to it.

For Claude Models on Google Cloud (Google managed), the Anthropic Go SDK supplies the `vertex` package:

```go
import "github.com/anthropics/anthropic-sdk-go/v2/vertex"
```

The package has two entry points, and both take a context, a region and a project ID:

```go
vertex.WithGoogleAuth(ctx, region, projectID)
vertex.WithCredentials(ctx, region, projectID, creds)
```

`vertex.WithCredentials` accepts a fourth argument, `creds`, for credentials that the studio passes in explicitly, while `vertex.WithGoogleAuth` takes none. The studio should not confuse this with the Anthropic-managed offering on Google Cloud, which the SDK serves through a separate package named `googlecloud`.